Two agents at a catering business have very different rhythms. One drafts prep lists all day long, and the other reconciles supplier invoices a few times a month. Both run their commands on the company's own machines, and the developer wonders whether both need a process that never stops.

Claude Managed Agents self-hosted sandboxes (beta) allow either deployment pattern for the environment worker, the process that claims sessions from a `self_hosted` environment's queue and runs their tool calls. You can run an always-on worker, or you can trigger workers from webhooks.

An always-on worker matches the steady prep-list agent, and one can be run with the `ant` CLI. Webhook-triggered workers match the occasional invoice agent. If no worker is connected when a session is created, the session stays queued rather than failing.